**Stopping an action when a Claude Code hook breaks**

A hook that is meant to check an action offers no protection if its own failure lets the action proceed. Claude Code 2.1.295, released on October 8, 2026, introduced a way to make a broken hook stop the action. A failure to start, a timeout and an unexpected exit code all count. The release added this for two hook types, command and HTTP, and the setting to use is `onFailure` with the value `"block"`.